**Activity that moved out of the Claude Code grouping in spend reports**

A Claude Team or Enterprise organization looking under Claude Code in its spend report may not find everything that used to be counted there. Some activity that once fell under Claude Code has been broken out and is now listed on its own lines. The items moved this way include Code Review and security features.